**Scope of the per-routine bearer token**

The per-routine bearer token (prefixed `sk-ant-oat01-`) authenticates calls to the experimental Claude Code routine fire endpoint, and it is scoped to exactly one routine. A routine is a saved configuration of prompt, repositories and connectors on Claude Code on the web. If the token is compromised, whoever holds it can trigger that routine and nothing more. It grants no read access, no access to other routines, and no access to account data. Token semantics might change while the API remains experimental.